"What is a large language model?" is the question that the Claude Cookbook's Claude 3 Haiku finetuning tutorial (August 2024) sends to its finetuned model on Amazon Bedrock. The question travels as a user message in `messages`, with content `[{"type": "text", "text": "What is a large language model?"}]`. Alongside it are `"system": "JSON Mode: Enabled"`, `"max_tokens": 1000` and `"anthropic_version": "bedrock-2023-05-31"`. Python's `json.dumps` turns these four fields into a JSON string, which becomes the request `body` passed to the `boto3` `invoke_model` call.